A graduate student building his own chat client on Claude Managed Agents posts a question, then connects to listen for the answer, and finds that the first steps of the agent's work never show up live. The cause is ordering. A Managed Agents event stream only delivers events emitted after it attaches, so anything the session produced before the connection opened is missing from that stream.

The remedy is to open the stream first and send the message second. The assistant-ui quickstart in anthropics/claude-quickstarts works this way: the browser opens `/api/sessions/[id]/stream` before posting a message, and it keeps that single tail open across turns and across the pause while a tool approval waits. `session-controller.ts` enforces the order, and the quickstart's setup guide says not to move the send in front of the attach.